Workflow automation is a capability of the Zoho CRM connector for Claude. It concerns workflows, which Zoho CRM teams use to automate follow-ups. Per the connector's Claude marketplace listing, Claude can create, update, and list workflow rules and reorder their sequence. Claude can also manage task actions and review workflow configuration.